**Spreading two cache breaks across a session cost $0.95**

Raising effort from low to default and adding a tool at requests 12 and 17 cost $0.95 USD per session for a Claude Sonnet 5 triage agent on the 5-minute cache. Staying at default effort with no changes cost $0.81 USD. Anthropic ran five sessions per arm in August 2026, priced at list prices. The cheapest timing for the two changes, $0.75 USD per session, was the first request after the first compaction.